The status-report skill in Anthropic's Operations plugin generates status reports with KPIs, risks and action items, and it refers to a companion skill for guidance on risk. That companion is the risk-assessment skill. The instruction in status-report reads: "See the **risk-assessment** skill for risk matrix frameworks and severity definitions."